**Runbook: values you can't read back in Inference hooks settings**

Two kinds of credentials in the Inference hooks configuration for Claude Enterprise disappear from view: the webhook signing secret and the custom header values. Both help your AI security server, which returns allow or deny verdicts, trust the requests it receives.

*Before the first save,* have secure storage ready. A new configuration shows **Enforce verdicts** off with a **Requires endpoint** badge, and prompts go uninspected until an endpoint exists. Click **Configure**, fill in **Endpoint URL** with an `https://` address in the **Set up endpoint** dialog box, and click **Next** to save.

*Right after that save,* the signing secret is generated and shown a single time. Copy it before clicking **Next** again. Load it into your server, which uses it to verify the signature on every request, including the connection test.

*If the secret was lost,* there is no way to view it again. Rotation is the only option.

*If a test returns "Signing secret required",* the organization has no secret at all, and the test would go out unsigned. Under **Request signing**, click **Generate secret**, then run the test once more.

*When adding headers,* record each value elsewhere. You may define up to 16 static **Custom request headers**, which travel with every verdict request so the server can authenticate the caller. Values are encrypted in storage, and after saving the page lists only the names.

*When changing one header,* bring all the values, since saving any change requires re-entering each of them.

*When changing the URL,* expect every stored header value to be cleared so that credentials never go to a new destination. Enter them again afterward.